**Faster and usually cheaper for routine work**

More speed and, typically, lower cost with no loss in output quality are the gains from switching down after work on a larger model has been routine for a while. The tasks that qualify include mechanical changes, precisely describable edits, and questions about code Claude already has in context. For these, Lydia Hallie's article "Choosing a Claude model and effort level in Claude Code" (July 7, 2026) recommends selecting a smaller Claude model in Claude Code.